A self-hosted sandbox worker for Claude Managed Agents (beta) accepts runnable tools, so the tools of a Model Context Protocol (MCP) server have to be converted before the worker can serve them. The setup takes an MCP SDK installed next to the Anthropic SDK. Go projects run `go get github.com/modelcontextprotocol/go-sdk`, TypeScript projects run `npm install @modelcontextprotocol/sdk`, and Python projects run `pip install "anthropic[mcp]" "mcp>=1.24"`. The conversion itself is done by the Anthropic SDK's client-side MCP helpers.